**Should I delete earlier thinking blocks once the conversation moves to a fallback model?**

*My history has thinking from many earlier turns. I'm worried the backup model can't read it after the Claude SDK switches models on a refusal.*

You can leave the thinking blocks in turns that have no `fallback` block (the marker of a handover between models). The client-side refusal fallback middleware (beta) passes them through unchanged, and the Claude API drops the ones that the fallback model can't read.

Turns containing a `fallback` block follow different rules. There, the C#, Go, and Java SDKs remove thinking blocks that come before the last `fallback` block. In Python, TypeScript, Ruby, and PHP you leave those out yourself after a fallback partway through a stream.